**How an MCP server asks the client for more information**

Sometimes a Model Context Protocol (MCP) server cannot process a request without further input. The previous approach was for the server to send its own request, for example `elicitation/create`, `sampling/createMessage` or `roots/list`. Revision 2026-07-28 of the specification replaced that approach (SEP-2322). The server now places what it needs in the `inputRequests` field of an `InputRequiredResult`, whose `resultType` is `"input_required"`. The client answers by retrying the original request with `inputResponses` supplied. This exchange is called the Multi Round-Trip Requests pattern, abbreviated MRTR.